A Zoom Meeting SDK token is generated just before its user joins the meeting, so it does not have to remain valid for long. On that reasoning, the Meeting SDK authorization reference in the Zoom plugin, part of Anthropic's knowledge-work-plugins repository, holds that a signature expiring 10 seconds after generation leaves enough time to join. The signature is a JSON Web Token, and this 10-second window is set by its expiration claim, `exp`.